A `Stop` hook in Claude Code receives the path to the session transcript when Claude finishes responding. That makes it useful for maintaining CLAUDE.md instruction files. A script attached to the hook can review the session and propose CLAUDE.md updates while the gap that the session exposed is still fresh.